**Terminal, Code tab, and Claude Desktop under HIPAA terms**

A developer running Claude Code in a terminal and a developer using the Code tab of Claude Desktop are in the same category for HIPAA coverage on a Claude Enterprise plan. Both are using Claude Code (local mode). Someone working with Cowork inside Claude Desktop is using Cowork (local mode). The Primary Owner's HIPAA configuration, currently offered only to organizations with an Anthropic account team, applies to these two local modes.